Anthropic's Code Modernization Playbook identifies four sectors as "ripe for disruption": financial services, healthcare and pharma, retail, and manufacturing. Its reason is that these sectors remain heavily dependent on legacy systems. The playbook says this dependence creates opportunities for innovative competitors, who can capture market share by offering superior digital experiences and operational efficiency.